**Q: Once I add a batch tool, I remove my regular tools from the request, right? It wraps them anyway.**

Keep them in. In the Claude Cookbook pattern published March 5, 2025, the batch tool (a meta-tool that wraps several invocations of your other tools) is passed alongside the regular tools and doesn't replace them. With the Anthropic Python SDK, where `client` is `Anthropic()` and the three variables in `tools` are your tool definitions:

```python
response = client.messages.create(
    model="claude-sonnet-5-5",
    messages=[{"role": "user", "content": "What's the weather and time in San Francisco?"}],
    max_tokens=1000,
    tool_choice={"type": "auto"},
    tools=[weather_tool, time_tool, batch_tool],
)
```

With all three available, Claude can either use `batch_tool` or call the weather and time tools directly. In the recipe's recorded run, `claude-sonnet-5-5` called them directly in parallel.